Marisol runs operations at a logistics firm. Everyone on her team uses an AI assistant privately, in separate browser tabs, and she wants to learn how people and AI could work as a single group instead. She also wants proof that other companies have done it, and a practical first step.

The Claude Academy collection "Building effective human-agent teams" covers all three needs. It teaches how people and AI agents work together as one team, and it shares insights from companies already working this way, including Anthropic and Slack. It then shows how to begin, either by getting started with Claude Tag or by building your own agent. Marisol can read the material on how human-agent teams work, move to the company stories, and finish with whichever starting route suits her group.